**One of my Claude MCP client spans has `error.type` set to `-32602` and another says `invalid_request_error`. How is that value chosen?**

For a failed message that the Claude API sent to an MCP server, the OpenTelemetry span takes the first case that applies:

1. The server returned a JSON-RPC error: its `code`, such as `-32602`.
2. The Messages API request failed first: the request's error type.
3. A `tools/call` request, or a message about it, failed: `tool_error`.
4. Connecting to the server or listing its tools failed. The Messages API reports `invalid_request_error`, or `tool_error` when it connects for a tool use. Managed Agents reports `mcp_authentication_failed_error` if authentication failed, otherwise `mcp_connection_failed_error`.

A `tools/call` that got a JSON-RPC error therefore shows the code, not `tool_error`.